**Get Bundle Domain (Claude Tag)**

Get Bundle Domain is a beta organization endpoint of the Claude API that retrieves one Claude Tag Bundle Domain, meaning one entry by which a Bundle allows or blocks requests to hosts. The path carries two identifiers: `bundle_id` for the Bundle and `domain_id` for the Bundle Domain.

```
GET /v1/organizations/claude_tag/bundles/{bundle_id}/domains/{domain_id}
```